# Reference: What Goes in Each Section of a competitive-brief Output

Briefs produced with the competitive-brief skill (product-management plugin, Anthropic's anthropics/knowledge-work-plugins repository) contain seven sections. The skill's instructions to Claude for each are as follows.

**Competitor Overview.** Each competitor gets a company summary covering founding, size, funding or revenue if public, and target market. The section adds product positioning, meaning how the company describes itself and whom it targets, and recent momentum such as launches, funding, partnerships and customer wins.

**Feature Comparison.** Capabilities are compared across the key areas relevant to the analysis.

**Positioning Analysis.** Four elements are examined per competitor: target customer, category claim, key differentiator and value proposition.

**Strengths and Weaknesses.** Strengths are where a competitor genuinely excels and what customers praise. Weaknesses are where it falls short and what customers complain about. The instruction is to be honest and evidence-based, without dismissing competitors or inflating their weaknesses.

**Opportunities.** This section looks for gaps in competitor offerings that could be exploited, customer requests that no one provides well, competitor bets the team disagrees with, and market shifts that could advantage the team's approach.

**Threats.** The questions are where competitors are investing heavily, which competitive moves could disrupt the team's position, where the team is most vulnerable, and what a "nightmare scenario" competitive move would look like.

**Strategic Implications.** The final section returns to product strategy. It asks what to build, accelerate or deprioritize, where to differentiate versus achieve parity, how to adjust positioning or messaging, and what to monitor going forward.